**Decision guide: does the Validity Engage plugin for Claude fit the task?**

Four questions settle whether the Validity Engage plugin, a listing in the Claude marketplace that connects Claude to Validity Engage, suits a given job.

**Is the needed data in a covered category?** The plugin retrieves Inbox placement data, Deliverability data, and Competitor Intelligence & Inspiration data. A request that falls under one of these three headings matches what the plugin is for.

**Does the task involve Pre-send QA?** If so, the plugin is not a fit at present, because Pre-send QA is not currently supported.

**Does the task require changing something in Validity Engage?** The plugin is read-only. It suits work that consists of retrieving and viewing data, and it does not suit work that depends on creating or editing anything on the Validity side.

**Does the user have a Validity account?** An authenticated Validity account is required. The credentials carry a different name from the product: users sign in with their Litmus login. Someone without such an account does not meet the requirement, whatever the answers to the earlier questions.

When the data is in a covered category, the job needs neither Pre-send QA nor write access, and the account is in place, the plugin applies. In that case the data the user sees in Claude has been pulled directly from Validity's APIs.